**Q: New to Claude prompt caching. What do I actually write to mark something as cached, and can I make it last longer?**

You add a `cache_control` field to a content block in your Claude API request. That marker is called a breakpoint, and it caches the prompt up to that point. The entry's lifetime is its TTL (time to live), and you have two choices.

The default is a 5-minute TTL:

```json
"cache_control": {"type": "ephemeral"}
```

For the 1-hour TTL, add a `ttl` field:

```json
"cache_control": {"type": "ephemeral", "ttl": "1h"}
```

The `type` is `ephemeral` in both forms. Leaving `ttl` out gives you five minutes, and setting it to `"1h"` gives you the longer lifetime.